A sales operations lead who has connected Claude to her company's Redshift warehouse wonders why the agent doesn't simply run the AWS command-line tool she uses on her laptop. The redshift plugin in Anthropic's claude-tag-plugins GitHub repository explains it in the Amazon Redshift Data API reference of its redshift-api skill. The AWS CLI command `aws redshift-data <action>` wraps the same request shapes with kebab-case flags, but it is not available in that runtime, so Claude calls the API over raw HTTP instead.

She also notices that the authorization line looks empty. Claude sends the `Authorization` header as a placeholder, and the runtime replaces it with a real AWS request signature:

```
Content-Type: application/x-amz-json-1.1
X-Amz-Target: RedshiftData.<Action>
Authorization: placeholder
```